One morning, a weather-data startup's automation can't find the stored login that Claude uses for a forecasting service, though a teammate merely pasted a fresh key into the web settings the night before. The script had saved the login's identifier.

How a Claude Tag credential's secret is replaced decides whether its `id` survives. Through a request to the Claude Tag API (beta, Claude Enterprise organizations only), the Activity Feed records `ccr_agent_proxy_credential_updated` and the `id` stays the same. When a person enters a secret in claude.ai, the feed records `ccr_agent_proxy_credential_rotated` and the credential receives a new `id`.

To recover, find the rotated event whose `previous_credential_id` equals the saved value and take the current one from its `credential_id`. Replacing secrets through the API avoids the identifier change altogether.